**Can Claude load just one member of a deferred toolset?**

No: discovery through tool search brings every enabled member into Claude's context at once. An ordinary tool marked `defer_loading: true` loads when a search finds that tool, but two Claude API toolsets are treated as indivisible, both when deferred and when expanded. Their enabled members therefore all need the same `defer_loading` value. The toolsets in question are computer use, `computer_toolset_20260801`, and browser use, `browser_toolset_20260801`.